A bootcamp student is writing a parser for what Zoom sends back when his practice bot asks for permission to call the API, and he needs the field names. The authentication-flows guide in the Zoom plugin, part of Anthropic's knowledge-work-plugins GitHub repository, shows this JSON response to a Server-to-Server OAuth token request:

```json
{
  "access_token": "eyJhbGciOiJIUzI1NiJ9...",
  "token_type": "bearer",
  "expires_in": 3600,
  "scope": "meeting:read meeting:write user:read",
  "api_url": "https://api.zoom.us"
}
```

The `access_token` field holds the credential that later API calls carry, and `token_type` is "bearer". The value of `expires_in` is 3600 seconds, which is the 1-hour token lifetime. His parser should treat `scope` as a single string of space-separated names, since the example does not use an array. The last field, `api_url`, is "https://api.zoom.us".